Researching a company or a market with Claude can call for several kinds of data: prices both current and historical, financial statements and metrics, earnings, news, and operating key performance indicators (KPIs). It can also require primary-source filings made with the U.S. Securities and Exchange Commission (SEC), insider and institutional ownership, index fund holdings, interest rates, and stock screening. One Claude marketplace listing claims all of these areas for a single plugin, Financial Datasets.